Priya, a platform engineer, has stored an API token on her company's own server and wants Claude sessions to use it without pasting the value into claude.ai. The fit is a secret reference on Claude Code's self-hosted Agent Proxy: claude.ai saves only `secret:<id>`, and the id names an entry in the proxy's secrets file.

In a Claude Tag bundle's custom connector, she sets **Credential type** to **Bearer** and selects **Use secret references from your self-hosted agent proxy**. She keeps `Authorization` as the header name and enters `example-api-token` in the **Secret reference** column, which the form saves as `secret:example-api-token`. Then she puts `api.example.com` in **Allowed websites**. That host must also appear in the entry's `allowed_hosts`.

If the checkbox is missing, she shouldn't type `secret:<id>` into the value field, because the form would save that text as the secret itself.